# Memo to a New Teammate: How Our Agent Reaches Its MCP Server

Welcome aboard. You asked why our Claude Managed Agents definition has a server address but no credentials, so here is the setup in the beta TypeScript SDK.

```typescript
const agent = await client.beta.agents.create({
  name: "MCP Agent",
  model: "claude-opus-5-6",
  mcp_servers: [
    { type: "url", name: "my-tools", url: "https://my-mcp-server.example.com/sse" },
  ],
  tools: [
    {
      type: "agent_toolset_20260401",
      default_config: { enabled: true, permission_policy: { type: "auto" } },
      configs: [
        { name: "web_fetch", enabled: false },
        { name: "web_search", enabled: false },
      ],
    },
    { type: "mcp_toolset", mcp_server_name: "my-tools" },
  ],
});
```

Nothing is missing from that call. An `mcp_servers` entry carries `type: "url"`, a `name` and a `url`, with no auth. Credentials are stored in a vault, and the session attaches the vault:

```typescript
const session = await client.beta.sessions.create({
  agent: agent.id,
  environment_id: environment.id,
  async_tools: { type: "enabled" },
  vault_ids: [vault.id],
});
```

Note the square brackets. Because `vault_ids` is an array, a session can attach a single vault or several, each holding credentials for MCP server URLs that the agent declares.

You will also see `"my-tools"` twice in the agent. The `mcp_toolset` entry finds its server through `mcp_server_name`, which repeats the `name` from `mcp_servers` instead of the URL.

One habit to keep: agents are persistent, so we create this one during setup, store its ID and pass that ID to each new session. Please keep `agents.create` out of the request path.